Messages sent and screens viewed cannot be measured from the load records in the Claude Compliance API Activity Feed. A mobile, desktop or web Claude app may fetch a chat in the background, or may display a cached file without fetching it. Each fetch from Anthropic's servers adds an entry, repeats included, so totals differ by platform. The records in question are the `claude_*_viewed` types, such as `claude_chat_viewed`, `claude_file_viewed` and `claude_project_viewed`, and they show app loads rather than human viewing.